**Making a Claude app cheaper or faster: what to settle first**

A developer who wants lower cost per request or lower latency, with quality held steady on a fixed eval, should not leave it ambiguous whether the model and request settings can change. The largest improvements for those two goals usually come from there. During scoping in the `/claude-api hillclimb` workflow, get a clear yes or no on the choice of model and on the API parameters: caching, `effort` and `max_tokens`.